**Method 1: search results from a tool call**

Method 1 for supplying search results in the Claude API has a custom tool return `search_result` blocks, each with a source, a title and text that Claude can cite. It fits dynamic content: real-time searches and dynamic RAG (Retrieval-Augmented Generation) applications. The tool has two duties. It sends back only the most relevant results to avoid context overflow, and it returns an appropriate message when a search fails. A Python tool definition:

```python
knowledge_base_tool = {
    "name": "search_knowledge_base",
    "description": "Search the company knowledge base for information",
    "input_schema": {
        "type": "object",
        "properties": {"query": {"type": "string", "description": "The search query"}},
        "required": ["query"],
    },
}
```